Rashid supports a team that uses Macs, Linux workstations and Windows laptops. Each person needs to hook a local tool server into Claude's desktop app, and one colleague reports that the settings file is nowhere on the disk.

Claude for Desktop reads its Model Context Protocol (MCP) server configuration from `claude_desktop_config.json`. The location depends on the operating system:

- macOS: `~/Library/Application Support/Claude/claude_desktop_config.json`
- Linux: `~/.config/Claude/claude_desktop_config.json`
- Windows (PowerShell): `$env:AppData\Claude\claude_desktop_config.json`

If the file does not exist, it has to be created, which resolves the colleague's problem. Any text editor will do. With VS Code installed, these commands open it:

```bash
# Linux
code ~/.config/Claude/claude_desktop_config.json
# macOS
code ~/Library/Application\ Support/Claude/claude_desktop_config.json
```

```powershell
code $env:AppData\Claude\claude_desktop_config.json
```

Servers then go under the `mcpServers` key in that file.